**I need a mock for unit tests. What does the Claude API send back on a successful user profile delete?**

A successful call to Delete User Profile (`DELETE /v1/user_profiles/{user_profile_id}`) gives status 200 and a JSON `DeletedUserProfile` body like this:

```json
{
  "id": "uprof_011CZkZCu8hGbp5mYRQgUmz9",
  "type": "user_profile_deleted",
  "user_profile_id": "uprof_011CZkZCu8hGbp5mYRQgUmz9"
}
```

In your mock, keep `type` fixed at `"user_profile_deleted"` and give `id` and `user_profile_id` the same `uprof_` value, since they always match. Write your assertions against `user_profile_id`, because `id` is deprecated.